**Keeping wrapper-supplied MCP servers alive through mid-session updates**

The MCP servers delivered to a self-hosted Claude Code session (public beta for Team and Enterprise plans) can be updated while it runs. Servers that your wrapper script adds from a file survive such an update when the child process receives the wrapper's full environment, which `exec` provides. Versions before v2.1.299 stopped that file's stdio, HTTP and SSE servers at the first update that omitted their names. The wrapper names the file with `--mcp-config`, placed after the forwarded arguments:

```bash
exec "$CLAUDE_RUNNER_CLAUDE_BIN" "$@" --mcp-config /etc/claude/mcp.json
```